Where a protocol writer finds product details depends on the product's status. Final labeling usually covers a marketed device, while an investigational device is usually documented by proposed labeling and/or a material safety data sheet (MSDS). A licensed or approved drug or biologic has a package insert, a licensed device has device labeling, and an investigational drug or biologic has its Investigator's Brochure (IB). These pointers support the description of the study intervention(s) and control product in Section 6.1.1 of the FDA Clinical Protocol Template, an asset of the clinical-trial-protocol skill in anthropics/healthcare.